**Can I pull our repo's CLAUDE.md into Claude Tag's instructions field with something like `{{include:...}}`?**

No. The custom instructions field in Claude Tag (Claude in Slack) is plain text and is inserted exactly as written. It has no include or template syntax, so `{{include:...}}` is passed through literally, and Claude sees those characters and not the file's contents. To give Claude a repository's `CLAUDE.md`, grant Claude the repository and then name that repository in your request. Claude clones it, and the `CLAUDE.md` loads after the clone completes.